"AI Fluency for Creative Work" on Claude Academy places its work upstream of prompting, meaning before the point at which a creator writes instructions for an AI. The course holds that the important decisions have already been made by the time a prompt is written. Its attention goes to that earlier stage, where a creator uses analytical tools to determine whether and how to use AI in their practice.